**I'm writing an MCP client for Streamable HTTP. When do I send `Mcp-Name`, and what goes in it?**

Send it on three request types: `tools/call`, `resources/read` and `prompts/get`. For those methods, Model Context Protocol (MCP) revision 2026-07-28 makes the `Mcp-Name` header required. Its value mirrors `params.name` or `params.uri` from the JSON-RPC body, so calling the tool `get_weather` gives `Mcp-Name: get_weather`.

Some names and URIs can't be safely written as a plain ASCII header value, for example when they contain non-ASCII characters. In that case your client must use the Base64 sentinel format, which wraps the Base64 encoding of the value's UTF-8 form in fixed, lowercase markers:

```text
Mcp-Name: =?base64?{Base64EncodedValue}?=
```